Tracing a bug through anthropic-sdk-python, a maintainer ends up in code that was copied in from another project, and a newer upstream version already fixes the problem. Typing the fix in by hand looks quicker.

Code copied in this way is called vendored, and in this repository it lives in `src/anthropic/_vendor/`. The repository's CLAUDE.md says to re-copy it from upstream rather than edit it. One more step goes with the copy: each vendored package has a `NOTICE.md` that lists any local changes made to it, and those changes must be carried over on a re-copy. So the maintainer reads the package's `NOTICE.md`, copies in the upstream code, and then applies the listed local changes to the fresh copy.